**I assumed sharing Claude Code wins meant running a demo meeting with slides. Is there anything lighter?**

There is, and it needs no meeting at all. The Claude Code champion kit proposes a weekly show-and-tell thread. Every Friday, post this question where your team reads:

> What did Claude help you with this week?

Nobody has to prepare, build slides or attend anything. A screenshot and a short description are enough for a reply. For the champion, meaning the teammate who encourages others to use Claude Code, the cost comes to about two minutes per week.